Every morning Claude posts a pipeline digest in the sales channel on a schedule that Hannah, a sales operations specialist, arranged months ago. Forty people read it. The finance team asks whose name the cost falls under in the per-person report.

It falls under Hannah's. In Claude Tag, which is Claude working in Slack, spend for a scheduled routine is attributed to the person who set that routine up. Finance sees it in her row when the beta cost endpoint of the Usage and Cost Analytics API (Claude Enterprise plans) is grouped by `claude_tag_user_id`.

There is one exception. If a routine's creator can't be identified, its spend goes to the row where `claude_tag_user_id` is null, the row for spend with no attributable person. Either way, channel work bills to the organization's usage balance and not to Hannah's seat.